**Telling a bad password from a dropped connection**

An engineer on a museum audio-guide project uses an agent to draft exhibit scripts. One morning her self-hosted Claude Managed Agents server, run with Docker Compose, answers its readiness check with `not_ready`. Inside the answer, the check with the state `failed` is `database`.

That failure has two possible meanings. The database may have rejected the server's login, for example because of a wrong password. Or a connection to the database that was already open may have broken. The server log tells her which one happened:

```bash
docker compose logs -f cma-server
```

If the log shows neither a rejected login nor a broken connection, her next step is to check that the server can reach the database. A rejected Claude API key is a separate problem, which appears as a failed `upstream` check.